When a review applies the root instructions but ignores included rule files and subdirectory checks, missing branch protection is one cause to check. With an unprotected default branch and a base branch that has no protection rule of either kind, classic or ruleset, just one file is used: the root `REVIEW.md` on the default branch. Claude Code's Code Review reads the included and subdirectory files only from a branch that it counts as protected.